**Q: What's `setup.force` for in the MCP tunnel Helm chart (Claude Enterprise)? Nothing has failed on our side, but a fix says to run setup again.**

When neither the first install nor an upgrade failed, you rerun setup by leaving the release installed and applying the change. The `setup.force` value matters if the install uses your own certificate authority (CA): to make setup run in that case, add the flag right after the values file argument, so that part of the command reads:

```bash
-f values.yaml --set setup.force=true
```

There is no uninstall in this path. Keep the `mcp-tunnel` Secret, since it can hold a CA that is already on the tunnel and setup keeps that CA. Note too that setup doesn't run if your certificate option is your own server certificate.